Budget planning is under way for a customs tariff lookup agent on `claude-opus-5-6`, and one engineer lists `"drop_block"` as a free fix for the Claude API's "bound to a different conversation" error. The beta setting, `thinking.block_binding.prefix_mismatch_behavior: "drop_block"` sent with `anthropic-beta: thinking-binding-controls-2026-08-01`, does end the errors by discarding thinking blocks whose preceding content changed, but it isn't free.

- **Prompt cache:** it is invalidated from the first dropped block onward.
- **Output tokens:** Claude can spend more of them working out reasoning it can no longer read.
- **Results:** output quality and latency can be affected.

When the code changes something on every turn, each turn loses earlier thinking and the increase repeats. Before depending on `"drop_block"`, the team should run evals on its own tariff lookups and budget from those results.